**Troubleshooting `anthropic_beta_telemetry_destination`**

These cases concern the resource in the Anthropic Terraform provider (public beta) that defines an OpenTelemetry destination. In it, `endpoint_url` is the base URL of the collector's OTLP/HTTP endpoint, and `headers_wo` is the write-only map of request headers sent with every delivery.

**`header_names` reads back empty after the endpoint moved.** The attribute lists the registered header names. If the scheme, host or port of `endpoint_url` changes while `headers_wo_version` stays the same, the API removes all headers from the destination. The provider resends them only once `headers_wo_version` changes. To avoid the gap, change that number in the same apply as the URL, or replace the resource with `terraform apply -replace`.

**A header name is rejected.** Some names are reserved, among them `host`, `cookie` and `user-agent`, along with names that begin with `content-`, `proxy-`, `x-forwarded-` or `anthropic-`. Swapping a hyphen for an underscore does not get around the rule, because the check counts `_` as `-`.

**The API no longer accepts a beta value.** The resource's `betas` argument lists values for the `anthropic-beta` header, added to the provider's `betas`. Correct the list and run:

```
terraform apply -refresh=false
```

A change to this list alone updates the resource in place.

**The collector's path is unclear.** A prefix such as `/otlp` may be part of `endpoint_url`. The per-signal path `/v1/traces` should be left out, since the API appends it at delivery. When the collector takes traces on some other path, set `traces.endpoint_url` as well.